Where do the name and type of an uploaded file come from when a Go program gives the Claude API only a stream of bytes? The Anthropic Go SDK inspects the value it was handed. With no helpful methods, the multipart form part has an empty file name and the content type `application/octet-stream`. The name is filled in when the value has `Filename()` or `Name()`, and the type changes when it has `ContentType()`. These methods are optional because file upload parameters in multipart requests require only an `io.Reader`.